Kwame wrote a Model Context Protocol (MCP) server for a travel team, and it suggests city names as agents fill in a prompt. Testers report that results arrive alphabetically, that "Barclona" finds nothing, and that one busy client floods the server with calls.

The MCP guidance for completion, the `completion/complete` mechanism for suggesting argument values, addresses each complaint. Servers SHOULD return suggestions sorted by relevance, implement fuzzy matching where appropriate, rate limit completion requests and validate all inputs. For Kwame, relevance sorting replaces the alphabetical order, fuzzy matching is the tool for near-miss spellings, and rate limiting reins in the busy client. Rate limiting and input validation also appear among MCP's security requirements for completion, where implementations MUST provide them.